Twenty is the maximum number of saved agents that a Claude Managed Agents agent can have listed for spawning as session threads. Listing none is expressed either with null, which is the default, or with an empty array, and the two are equivalent. The list lives in the enabled subagents setting of the beta Agents API under the name `predefined_agents`:

```
predefined_agents: optional array of BetaManagedAgentsMultiagentPredefinedAgentParams or null
```